**Deciding rollback criteria early, and two related habits**

The moment to settle when a release should be rolled back is before deploying rather than in the middle of the deploy. Routine deploys deserve a checklist as much as any other, since a checklist prevents the "I forgot to..." kind of mistake. Tailoring the checklist to a team's stack can be done one time and then reused. This advice makes up the three tips attached to `/deploy-checklist`, a skill Anthropic publishes in the Engineering plugin of its knowledge-work-plugins GitHub repository.